`agent_archived_error` is the `error.type` that a scheduled deployment in Claude Managed Agents (beta) records when its agent references an archived subagent. The failure surfaces at the next trigger of the deployment's cron schedule. That trigger writes a failed deployment run, the record of an attempt to start a session, with `error.type: "agent_archived_error"`, and it pauses the deployment so that scheduled triggers stop.